Midway through asking Claude Code to test a multi-step order form on her staging site, Mei-Ling sees a confirmation box appear in the terminal. She expects many more clicks on the same site and would rather not approve each one.

The box is the permission dialog of Claude Code's Chrome integration, which controls the browser through the Claude in Chrome extension. When Claude Code asks for permission before a browser action, the dialog starts with `Claude in Chrome wants to`. Mei-Ling can approve the action, and the dialog also offers an option to allow all actions on that site for the session. That option fits her case, and its scope is that site and that session. To manage permissions later, she can run `/chrome` at any time.